**We buy Claude through a cloud provider. Can a managed agent use our search tool's results there?**

*I keep hearing "it's on AWS and Google", so I figured any AWS or Google route would do.*

The specific route matters. `search_result` blocks in Managed Agents are listed for two cloud platforms: Claude Platform on AWS and Claude Models on Google Cloud (Anthropic managed), both with all models.

The combination is not listed for Amazon Bedrock, Amazon Bedrock (bedrock-runtime), Claude Models on Google Cloud (Google managed) or Microsoft Foundry. Those four list search results for the Messages API only.

On a platform that does list it, return the blocks in tool results, such as a `user.custom_tool_result` event, and include `citations` with `enabled` set to `true`. The `agent.message` events won't include citations.